**Briefing for Legal Leadership: How the product-legal Plugin Captures Company Risk**

**Subject.** Anthropic's product-legal plugin, in the claude-for-legal GitHub repository, writes a practice profile through its cold-start-interview skill. Four parts of the profile template concern a general counsel (GC) directly.

**Company context.** Under "Who we are", the profile notes the product, consumer or B2B status, regulators, international regions, and consent decrees or active matters. It adds company stage, jurisdiction footprint and investor-driven risk overlays, for which the template lists board reporting, D&O constraints and public-company disclosure gating. Risk appetite is rated conservative, middle or aggressive and can vary by category. The profile also preserves the user's own words on "what keeps us up at night" and records the question the GC always asks.

**What blocks a launch.** Risk calibration is learned from the company's past launch reviews and sets the local meaning of P0 (the blocking end) versus FYI. "Usually blocks" gives each pattern a reason and a resolution path. "Usually requires work but ships" gives the work required and a typical timeline. "Usually FYI" explains why a pattern is fine at this company and attaches a caveat.

**What reaches the GC.** The Escalation template has three rows. Patterns from "usually blocks" are routed to the GC. Novel issues that the calibration table does not cover go to product counsel, then to the GC if unclear. Regulatory inquiries tied to a launch go to the GC immediately.

**Marketing copy.** The profile identifies whether product counsel or separate marketing legal reviews copy, and whether comparative claims are allowed with substantiation, discouraged or never permitted. It states the substantiation standard and collects commonly rejected claim patterns from the seed documents, the past reviews read during setup.